**Q: Sometimes I send a prompt right after launching Claude Code and it just sits there. I suspect my hooks. Can I tell, and can I back out?**

Yes to both, as of Claude Code 2.1.271 (September 14, 2026). That release improved hook feedback: while a SessionStart, UserPromptSubmit, PreToolUse or SessionEnd hook was running, the spinner said so and showed the elapsed time. A glance at the spinner therefore told you whether one of those four hook types was the cause of the wait.

Backing out was added for one case. Pressing Esc cancelled a prompt that was waiting on a SessionStart hook, which fits a stall right after launch. The Esc cancellation in that release was stated for SessionStart hooks specifically.